# Reference card: where a finished job's output goes

With async tools on the Claude Messages API, a tool call first answered with `status: "running"` accepts more results afterward. Such a late result is a `tool_result` block that names the earlier call's `tool_use_id` and rides in the application's next `user` message. What surrounds it depends on the state of the conversation when the output is ready.

| State | Placement |
| --- | --- |
| A request is in flight | Keep the output, and send it in the message after that request's response |
| The last response called tools | In the message that answers those calls |
| The last response called `wait`, the tool Claude uses when it has nothing left to do or say until a result arrives | Beside the answer to `wait`, in one message |
| The last response ended the turn | It may be the entire message, unless that response was empty |
| The last response has a server tool call or an MCP connector call with no result yet | A separate case with its own rules, which this card doesn't cover |

After a response with a `stop_reason` of `end_turn` that wasn't empty, the message can be this small. The result is final, so `status` can be omitted:

```json
{
  "role": "user",
  "content": [
    {
      "type": "tool_result",
      "tool_use_id": "toolu_04",
      "content": "Job 31: backup verified, no mismatches."
    }
  ]
}
```

When the message also answers other calls, the `tool_result` blocks can be arranged in any order among themselves. All of them come ahead of any text, which is the rule for every `user` message.